**I removed a session's cap to let a job finish. How do I put it back?**

Also, I originally set `max_list_cost.amount` to `"125"` thinking it meant $125, and it paused very early. Claude Managed Agents, beta.

**Answer:** The early pause came from the unit. `max_list_cost.amount` (`maxListCost.amount` in Java and PHP, `MaxListCost.Amount` in C# and Go) is a whole number of US cents written as a string. `"125"` is $1.25 USD, and $125 would be `"12500"`.

The cap cannot be restored on that session: once you remove a session's cap, you cannot set a new one. A session that was created without a budget cannot be given one later either, so set the budget when you create each session.